**I've heard WP Repo Standard's submit command checks a plugin against what WordPress.org reviewers flag. Is that accurate, and does it handle themes?**

That is accurate on both counts. The submit command of WP Repo Standard, run as `/wp-repo-standard:submit`, prepares a WordPress plugin or theme for the WordPress.org plugin or theme directory and sees it through review. According to its Claude marketplace listing, it audits three things against what reviewers flag: the code, the readme and the package. Themes are named alongside plugins in that description, so a theme headed for the WordPress.org theme directory falls within the command's scope, as does a plugin headed for the plugin directory.